**Tools, resources and prompts in a database MCP server**

Tools, resources and prompts, the three server primitives of the Model Context Protocol (MCP), can all appear in one server. Take an MCP server that provides context about a database. Its tools, which are executable functions, query the database. A resource, which is a data source, contains the database schema. A prompt, which is a reusable template, includes few-shot examples for interacting with the tools.